**Writing two connectors into one configuration**

Elena, a device-management engineer, must connect Claude Desktop on 3P to both an internal search service and a ticketing system. She pushes settings through MDM and needs to know what the value looks like.

The `managedMcpServers` key takes a JSON array with one object per managed MCP server, a connector that an administrator deploys to users' devices:

```json
[
  {
    "name": "internal-search",
    "transport": "http",
    "url": "https://mcp.example.corp",
    "oauth": true,
    "toolPolicy": { "search": "allow", "delete_document": "blocked" }
  },
  {
    "name": "ticketing",
    "transport": "http",
    "url": "https://tickets.example.corp/mcp",
    "headersHelper": "/opt/corp/bin/corp-sso-token",
    "headersHelperTtlSec": 900
  }
]
```

The first entry uses OAuth, allows the `search` tool, and blocks `delete_document`. The second names a headers helper, an executable that prints request headers, whose output stays valid for 900 seconds. That `headersHelper` path is for macOS and Linux devices, so Elena must write a different path for Windows machines.